Asking `claude-opus-5-6` for a haiku as a streamed reply in Java takes three settings: the model name, a token limit written as the long literal `64000L`, and the user's prompt. In the Claude Java SDK these go into `.model(...)`, `.maxTokens(...)` and `.addUserMessage(...)` on the `MessageCreateParams` builder, whose product is handed to `createStreaming`.

```java
MessageCreateParams params = MessageCreateParams.builder()
    .model("claude-opus-5-6")
    .maxTokens(64000L)
    .addUserMessage("Write a haiku")
    .build();

try (StreamResponse<RawMessageStreamEvent> streamResponse = client.messages().createStreaming(params)) {
    // read events with streamResponse.stream()
}
```